**Role drop-down in Claude Console invitations**

The role drop-down sets which role newly invited users receive in a Claude Console organization. It is part of the invitation flow that an organization Admin opens with "+ Invite" on the Members page (platform.claude.com/settings/members). Selecting a role comes after entering the email addresses and before clicking "Send Invites," so the role is chosen at invitation time.